A software developer is helping his brother link an etoro investment account to Claude, and out of habit he wants to see exactly which operations the link hands to Claude before they add it.

The etoro connector's listing on the Claude marketplace names them. The connector, etoro's official way of connecting an etoro account to Claude, provides three tools, which are the named operations it makes available to Claude:

- `execute-read`
- `get-all-routes`
- `get-route-spec`

The developer can read this list alongside etoro's statement that the connector is read-only and cannot place, close, copy or transfer. His brother will be able to ask Claude about his portfolio, open positions, balances and prices through the etoro connector, and for any trade Claude will send him to the etoro app or website to review and confirm it there.